Felix maintains an open-source library with several blind contributors. Wanting to be helpful, he committed this to the repository's `.claude/settings.json` so that Claude Code would be readable aloud for everyone who clones it:

```json
{
  "axScreenReader": true,
  "env": { "CLAUDE_AX_SCREEN_READER": "1" }
}
```

It has no such effect. Project settings can't turn on Claude Code's screen reader mode, the plain, linear text interface for tools such as NVDA. Claude Code ignores both the `axScreenReader` key and a `CLAUDE_AX_SCREEN_READER` value under `env` in a project's `.claude/settings.json` and `.claude/settings.local.json`, whatever their value.

Each contributor turns the mode on personally instead: by starting with `--ax-screen-reader`, by setting `CLAUDE_AX_SCREEN_READER` to `1` in their shell, or by adding `"axScreenReader": true` to their user settings file and restarting Claude Code. Felix can put those steps in the contributor guide.